**Seeing retired keys while a control is off**

A user profile whose encryption key control is off for Claude on Google Cloud's Agent Platform can still show keys that a region has retired. Each such entry gives an expiry time, the External Key ID (`ekey_...`) and a region code such as `us`:

```json
{
  "expires_at": "2026-09-29T09:14:03Z",
  "external_key_id": "ekey_01SDCCSbTxrXDpWc1phhtcfK",
  "region": "us"
}
```

The Claude API's beta Get Google-Managed Data Controls endpoint lists these entries under `retired_keys` in a `cmek` control of `type: "disabled"`. A disabled `storage` control has the counterpart array `retired_buckets`, which may hold nothing (`[]`).